Three questions decide how a company should run Claude on Amazon Web Services (AWS), in Anthropic's account. What does the compliance team need? Which tools do the engineers already use? How many people across the organization need access? Because the answers shape what gets built, Anthropic says that no single path exists. This view comes from its webinar "Enterprise Transformation with Claude on AWS: Paths to Production", which is available on demand.